While reworking a pitch deck, a sales manager asks Claude for PowerPoint to tighten a slide and gets "Something went wrong with your request." His company deploys the Claude for M365 add-ins through a third-party platform, so prompts go to an LLM gateway or a cloud provider that the organization chose.

That message, like a 400 error, means the gateway or cloud provider rejected the request. To learn why, he selects Copy error details, or the copy icon, next to the error. The text under `Raw error` shows the gateway's or provider's own message, which he forwards to IT. The gateway or provider logs have more detail, so the administrator looks there next.